Rather than write a separate function for every GitHub lookup his agent might need, a platform engineer named Luis can connect the GitHub MCP (Model Context Protocol) server. According to the Claude Cookbook's Observability Agent notebook (September 12, 2025), this gives the agent over 100 GitHub-specific tools, enough to monitor workflows, analyze CI/CD failures and offer actionable insights for production systems. With the `claude_agent_sdk` Python package, the server runs through Docker:

```python
github_mcp = {
    "github": {
        "command": "docker",
        "args": ["run", "-i", "--rm", "-e", "GITHUB_PERSONAL_ACCESS_TOKEN",
                 "ghcr.io/github/github-mcp-server"],
        "env": {"GITHUB_PERSONAL_ACCESS_TOKEN": os.environ.get("GITHUB_TOKEN")},
    }
}
options = ClaudeAgentOptions(
    model="claude-opus-5-5",
    mcp_servers=github_mcp,
    allowed_tools=["mcp__github"],
    disallowed_tools=["Bash", "Agent", "WebSearch", "WebFetch"],
    permission_mode="acceptEdits",
    setting_sources=[],
)
```

Luis needs `disallowed_tools` to truly restrict the agent, because `allowed_tools` only controls permission prompting; otherwise Bash and the `gh` CLI stay available.